A data scientist, Hana, built a viewer that shows what her agent reads. Two things confuse her teammates: a long notebook sometimes shows only some of its cells with no sign that more exist, and some files can be read but then can't be changed, with no explanation on screen.

The Claude Agent SDK for TypeScript addressed both in release 0.3.346 by adding two optional fields to the Read tool's output. Notebook output gained `part`, holding `firstCell` and `totalCells`, which is set when `cells` holds only some of the notebook. File output gained `notText`, which says why the Edit and Write tools would refuse the file.

Hana can display `firstCell` and `totalCells` whenever `part` is present, and show the `notText` reason beside the file. Both fields are optional, so her viewer checks for them first.